**Q: I just heard about Descript's plugin for Claude. Do I have to upload a file every time, or can it use recordings I already have? And what kind of jobs do people give it?**

Uploading isn't the only route. The Descript plugin for Claude lets you start from a file, a link, or your Descript drive. From there you describe the result you want. The plugin's listing gives three examples: cleaning up a podcast episode, cutting an interview down to its best moments, and turning a webinar into short social clips for TikTok, Instagram, or YouTube.